Budget season arrived at a university research institute, and finance manager Helen Okafor was building a three-year forecast. For the Claude Enterprise line, she copied this year's numbers forward: a count of Standard seats, a count of Premium seats, and the same structure in every column.

That forecast has a flaw. Standard and Premium seats belong to the older seat-based Enterprise plan, and organizations on that plan cannot continue with its billing model past their next contract renewal. Any year after the renewal should be modeled on the current usage-based Enterprise plan instead, where the seat fee covers access only and usage of Claude, Claude Code, and Cowork is billed separately at standard API rates. To discuss the migration, Helen can reach out to the institute's Anthropic Contact or to Anthropic's Sales team at claude.com/contact-sales.